Tired of typing an extra flag for three of her four Helm releases on EKS, Hannah opens a pull request that moves it into the settings file all four share.

Her reviewer rejects it. The releases are `cma-sandboxes` installs, each holding the self-hosted sandboxes of one Claude Managed Agents environment. They all run under one RuntimeClass, an object that belongs to the whole Kubernetes cluster. Helm refuses to create an object that another release owns, so only the first release creates it.

With `runtimeClass.create: false` in the shared file, the first release would read the setting too, and its next upgrade would remove the RuntimeClass that the sandboxes of every environment run under. Hannah leaves the key out of the file and keeps `--set runtimeClass.create=false` on each later release's `helm install` and `helm upgrade`.